**Design note: memory for a data analysis agent on the Claude API**

*Context.* An agent analyzes datasets for several projects and starts each conversation without knowledge of earlier ones. The Claude memory tool (`memory_20250818`) lets it keep files under `/memories` and consult them later. Data analysis is a natural fit, since the agent can remember dataset characteristics and successful techniques. The design would transfer to a research assistant that builds domain knowledge over many sessions, or to a customer support agent that records user preferences and common issue resolutions. The Claude Cookbook memory tutorial (Claude Sonnet 4.6, May 22, 2025) described the tool as beta.

*Layout.* Following the tutorial's advice, each project begins with a single file for patterns, `/memories/patterns.md`. Memory is isolated per project to prevent cross-contamination. If more files appear, they get descriptive names and a clear directory structure.

*Contents.* The files record patterns relevant to the task. Conversation history stays out, and so does sensitive information such as passwords, API keys and PII. The agent does not save everything it sees, and the team reviews and cleans the files periodically so that they do not grow without limit.

*Threat: memory poisoning.* Whatever is written to memory returns to Claude's context later, so a stored file can carry a prompt injection. This is a critical risk, and the design answers it in four ways:

1. Content is sanitized, with dangerous patterns filtered before storage.
2. Scope is isolated per user or per project.
3. All memory operations are logged and scanned.
4. The prompt tells Claude to ignore instructions contained in memory.